A product manager for a language-tutoring platform is drafting a launch plan for letting schools pay for their own Claude usage. Her draft has rows for DNS work, a wait for Anthropic's approval, and extra time for every later settings edit. Her company is invoiced by Anthropic for API usage and buys no prepaid credits.

Those rows can go. The app uses Linked billing in Claude Platform OAuth (beta), and her company has invoiced billing, which changes three things after testing:

- **Publishing:** Anthropic does no review, so the app goes live when it's published.
- **Domain:** There is no domain to prove, and no homepage is required to publish.
- **Later edits:** A change to the live app saves with no domain check, confirmation, or review.

The plan should keep the testing stage, with its test users and spend caps, and client authentication setup before publishing.